# Planning memo: sorting our MCP tunnels before we schedule migrations

To the platform team:

Before we book time for MCP tunnel work in Claude Enterprise, each tunnel needs a label. A tunnel is in scope if its release isn't supported or if it needs a later one. For those, open the tunnel's page at https://claude.ai/admin-settings/tunnels (**Organization settings > Tunnels**) and write down four things: whether a **Connect tokens** section exists, whether there is a **Beta** badge, whether there is a **Beta token**, and the text of any banner. These markers tell us what the tunnel runs, and a procedure written for a different starting point can disconnect it.

Use one of these labels:

- **Regular upgrade.** The tunnel runs release 3.0.0 or later. One that reached such a release from an alpha release belongs here too.
- **Alpha upgrade.** The tunnel runs a `3.0.0-alpha` release of the Helm chart, which has its own procedure.
- **Replace.** The tunnel runs Helm chart 2 or earlier, or the research preview's Docker Compose file. Its page carries the banner "This is a beta tunnel".
- **Blocked on access.** The page has neither a Connect tokens section nor a banner. That is a research preview tunnel in an organization without access to MCP tunnels. Ask the account team for access, then reopen the page and label the tunnel from what it shows at that point.

One rule needs care on Kubernetes: chart 3 never goes over a research preview install of chart 2. With Argo CD or applied `helm template` output, nothing blocks chart 3 from replacing that install. Whoever prepares a Helm upgrade therefore checks the install they are about to name against the earlier versions before going further.